**How "in a row" is counted with the auto mode countdown**

The countdown in Claude Code auto mode is the two-minute limit that can accompany the prompt shown after three classifier blocks in a row. The classifier is the model that reviews Claude's actions instead of you. In terminal sessions with the countdown, blocks count as in a row even when Claude reads files between them, or runs a command that your allow rules cover.